# Two conditions for access to Enterprise Frontier Safeguards

On Claude Models on Google Cloud (Anthropic managed), an organization receives Enterprise Frontier Safeguards (EFS), a beta feature, only when two things are true. It has accepted the EFS terms, and Anthropic holds a record that the organization doesn't process protected health information (PHI). Either condition alone leaves the organization without access.

Acceptance starts on the Programs page of the Claude Console, at platform.claude.com/settings/programs. The **Enterprise Frontier Safeguards** card there may offer **Accept terms** directly. When it doesn't, **Open Verification Portal** on the same page leads to the portal, which has its own **Accept terms** button and can first ask for confirmation of the program requirements.

The PHI record arrives by one of two routes. The portal may ask about PHI, in which case its prompts are the route. If it never asks, the Anthropic account team adds the record on request. The record has a cost, since it rules out HIPAA readiness for that organization.

One kind of company must not give this confirmation for its current organization: a company that holds both a Business Associate Agreement (BAA) with Anthropic and Legacy Zero Data Retention (ZDR). It shouldn't declare that organization free of PHI in the portal or through the account team, and it uses EFS in a new organization instead.

Sometimes the terms aren't reachable yet. A portal card reading **Apply** means that the company has to apply for EFS. A card reading **View** means that an application already exists. On that application's page, **Finish setup** leads to the terms, and if it's absent, the company waits for the decision. The account team or Anthropic support handles a portal that won't open and any lack of access that these cases don't explain.